# Troubleshooting memory files in self-hosted sandboxes

These entries cover Claude Managed Agents (beta) sessions on self-hosted environments. The worker is the process on your host that downloads attached memory stores to `/mnt/memory/` and syncs them.

**The agent's edit vanished, yet the tool call reported success.**
On a store attached with `access: "read_write"`, a likely cause is a conflict: the same memory also changed in the store since the previous sync. In that case the worker overwrites the local file with the store's version and drops the agent's change. The agent is never told. Look in the worker's log for a warning, because the loss is signaled nowhere else.

**A file the agent deleted has reappeared.**
If the memory was updated in a `read_write` store while the agent deleted its local file, the next sync restores the store's version to the sandbox. The deletion is lost just as silently as an overwritten edit, with only a logged warning to show for it.

**A file in a read-only store's directory differs from the store.**
Something other than the `write` and `edit` tools modified it, such as `bash`. With `access: "read_only"` the store is unaffected, but syncing doesn't restore the file until that memory has a new version in the store. Without a new version, the modified file remains until the worker finishes with the session and removes the directory.

**The work item failed after a read-only volume was mounted at the store's path.**
Remove the mount. It places a directory where the store belongs, and the worker fails the work item if it finds anything at that path.